The designer at a fitness studio's software shop has sketched a fully branded meeting window for the studio's Mac app, with its own buttons and layout. Dario, the only engineer, has not yet got a call to connect and is unsure whether to build the branded screen right away.

The practical guidance in the Zoom plugin's Meeting SDK macOS Guide sets an order for a macOS Zoom Meeting SDK integration. Step one reads "Get stable default UI flow first." Step two reads "Add custom UI and advanced controls incrementally." Following that advice, Dario would begin with the default UI and work until that flow is stable. The designer's branded window counts as custom UI, so it comes afterward, added piece by piece along with any advanced controls instead of all at once.